Priya, a backend developer at a lending startup, copied a few lines of example code that ask Claude for a spreadsheet, then searched the Anthropic Python SDK for `download_all_files` and could not find it.

The function belongs to the `file_utils` module of the Claude Cookbook, not to the SDK. The Cookbook notebook "Claude Skills for financial applications" (published October 15, 2025) imports it and uses it in its helper `create_skills_message`. That helper sends a beta Skills request through `client.beta.messages.create`, saves the files that Claude generated, and hands back two values:

```python
from file_utils import download_all_files

# end of create_skills_message, after the request returns `response`
results = download_all_files(client, response, output_dir=str(OUTPUT_DIR), prefix=prefix)
return response, results
```

`OUTPUT_DIR` is the target folder and `prefix` is the prefix for the downloaded files. Priya needs `file_utils` on her import path, and she unpacks the `(response, results)` tuple to get both the API response and the download results.